The Knowledge Graph Construction with Claude guide, part of Anthropic's claude-cookbooks GitHub repository, applies Claude to four tasks. They are named entity recognition, relation extraction, entity resolution, and entity summarization. The guide's README calls these "the classical KG construction tasks", where KG abbreviates knowledge graph, and it presents them as the work Claude is used for when building a knowledge graph from unstructured text.